Which thread actually handled the turn? That is the question to ask in Claude Managed Agents (beta) when a stream URL already includes `event_deltas[]` and still no `event_start` or `event_delta` (the live-preview events) shows up beside the buffered events. With a missing opt-in ruled out, the symptom means that the work happened on a thread other than the one being read; the session-level stream, for instance, previews the primary thread alone. To see the session's threads and identify the one that ran, call `GET /v1/sessions/{sid}/threads`.